**My practice is tribal court work. None of the categories in the regulatory-legal setup fit. What happens?**

Say so when asked. The `/regulatory-legal:cold-start-interview` skill in Anthropic's claude-for-legal repository names tribal court among practices its standard categories assume away, along with international arbitration, public international law, amicus-only work, academic consulting, pro bono panels, military justice and maritime. In that case Claude is instructed to invite you to describe your practice in your own words: what you do, who for, which jurisdictions and forums, and what the work looks like. It builds the profile from that description and flags which template fields were filled, adapted, or left empty because they don't apply. The skill's reasoning: "A profile built from a forced fit is worse than a sparse profile built from what's actually true."